**Tracking when a user switches the account advisor's memory on or off**

A user can change a personal setting that controls whether the account advisor's memory is on, and the change relates to the organization that the event identifies. Anthropic's Compliance API lists it through `GET /v1/compliance/activities` as part of a `claude_user_settings_updated` activity, the activity for updates to personal settings. Code that parses the entry should allow both `previous_value` and `current_value` to be true, false, null or absent. In the activity's `updates` array, the entry has the type `account_advisor_memory_enabled`.